The monitoring dashboard for a nightly job that summarizes IT incident tickets shows zero failed calls, yet several summaries are missing or cut off each morning. The job alerts on HTTP errors and retries them automatically, and neither mechanism has fired.

Refusals explain the mismatch. A refusal is what the Claude API returns when a safety classifier, a check on requests and responses, declines a request. It ends the response either before any output or partway through, which accounts for both the empty summaries and the truncated ones. The HTTP status is still 200, so error handlers and automatic retries don't catch it.

Detection has to look inside the response body instead of at the status code. In the Python SDK:

```python
if response.stop_reason == "refusal":
    print("This request was declined.")
```

The job should also count refusals separately, since error rates don't include them.